**Right now I find out how big a prompt is by sending it to Claude and reading the result. Surely there's a way to know beforehand?**

There is: the token counting API on Claude Platform. Its job is to estimate a request's tokens before you send that request, so you can see in advance roughly how much of the model's context window it would take.

What you've been reading is the after-the-fact number. Every Claude API response has a `usage` field reporting what the request consumed. The token counting API serves the earlier moment, when you can still shorten or reorganize the prompt. Leave room for the reply too, since Claude's output shares the same window.